**Q: My uncapped advisor calls come in around 1,600 tokens, nowhere near the 4,000-plus in Anthropic's benchmark. Is something misconfigured?**

Those numbers don't point to a problem. For the Claude API's beta advisor tool (`advisor_20260301`), typical advisor output on lighter workloads is 1,400 to 1,800 tokens, and 1,600 sits inside that range. The ~4,200 to 5,900 tokens measured without a cap came from a hard reasoning benchmark, and hard reasoning tasks draw substantially longer output from the advisor model.

Treat the benchmark figures as a way to size the savings ratio from setting `max_tokens` on the tool definition: roughly 7x at 2048 and roughly 10x at 1024 in that test. They are not a universal baseline for how much an advisor writes, so check the effect on your own workload.